The presentation pass in the math-olympiad skill is the step concerned with elegance, and it is kept apart from the work of establishing correctness. A presentation agent is handed the proof only after that proof has been verified, and its job is to find the cleanest way to say it. The skill is a competition math solver in Anthropic's claude-plugins-official repository.